A newly hired trial monitor assumes a study is over once the final patient walks out of the final appointment, and asks what else could be left to do.

Seven more items, according to the clinical-trial-protocol skill in Anthropic's anthropics/life-sciences repository. Its Section 10.2 defines planned study closure, as distinct from early termination, with eight items. The last participant completing the last visit is only the first one listed.

Beyond that, all data are collected and entered, and all queries are resolved. The database is locked, the statistical analysis is performed, and the final study report is prepared. Close-out visits take place at all sites, and the study records are archived. A protocol drafted with the skill describes planned completion in these terms, so the monitor can treat the eight items as the checklist for a study that runs to its intended end.